The cim-builder skill in Anthropic's Investment Banking plugin begins work on a Confidential Information Memorandum (CIM) by telling Claude to ask which inputs are available. The list covers management presentations, historical financials for 3-5 years, the budget or forecast, the company website and marketing materials, customer data (anonymized if needed), the org chart, and prior presentations or board decks. A quality of earnings report is also requested, if one is available.